A new hire on a small software team tries to set up the company's meeting-analysis project on a Windows laptop, and installing the Zoom library fails, although it works for a colleague on a recent Mac.

The library is the Zoom RTMS SDK, and it runs only on certain platforms. The RTMS troubleshooting guide in the partner-built Zoom plugin, in Anthropic's knowledge-work-plugins repository, lists darwin-arm64 (Apple Silicon) and linux-x64 as currently supported. It lists Windows, darwin-x64 (Intel Mac) and linux-arm64 as not yet supported. That accounts for the difference between the two machines, and an Intel Mac or an ARM Linux server would hit the same wall. For an unsupported platform, the guide's workaround is a manual WebSocket implementation, in which the app connects to RTMS over WebSocket directly instead of through the SDK.